**`forceLoginOrgUUID` and Claude Console organization IDs**

`forceLoginOrgUUID` in the Claude Desktop policy restricts which claude.ai organizations can sign in to the app, and it takes a claude.ai organization ID. Organizations that use Claude Console should check this case before deploying it. Setting the key on its own to a Claude Console organization's ID would lock your people out of Claude Desktop, so don't deploy it that way.